**Making users approve each search query in Claude Desktop on 3P**

By default, from Claude Desktop 19.9903.0, built-in web searches in the Claude tab of Claude Desktop on third-party (3P) go out with no approval prompt, and the `websearch` entry needs no `toolPolicy` for that. Where users must read each query before it leaves the device, an administrator can have the app ask ahead of every search, in Auto mode too. Two settings produce this: `WebSearch` set to `"ask"` in `builtinToolPolicy`, or `web_search` set to `"ask"` in the entry's own policy:

```json
"toolPolicy": { "web_search": "ask" }
```